To make a reply from `claude-opus-5-6` appear in the terminal bit by bit, a Python program needs each text fragment as soon as the Claude Messages API sends it. With the Anthropic Python SDK, the program enters a `with` block around `client.messages.stream()` and prints fragments without newlines, flushing after each one. The fragments come from iterating over `stream.text_stream`.

```python
client = anthropic.Anthropic()

with client.messages.stream(
    max_tokens=1024,
    messages=[{"role": "user", "content": "Hello"}],
    model="claude-opus-5-6",
) as stream:
    for text in stream.text_stream:
        print(text, end="", flush=True)
```